**I switched our self-hosted Claude Managed Agents server to Amazon Bedrock and the log says "upstream credential resolved". That means everything works, right?**

It confirms less than that. After you change `inference.provider` and restart your servers, this is the line to look for in the server log:

```text
level=INFO msg="upstream credential resolved" provider=bedrock
```

It tells you that the server found a credential for the provider. It is no proof that your account has a given model enabled. If a model is missing, the problem surfaces later, as a `session.error` on the first turn that uses that model. Seeing the log line and then getting that error is therefore consistent with a model that isn't enabled.